The Windows page file counts toward the room that Claude Desktop on third-party (3P) needs for the virtual machine it runs for tasks. Memory and the page file together should have at least 4 GB free when the virtual machine starts. The readiness check, a small standalone program that confirms a device can run the virtual machine, warns when less is free. Closing other apps or increasing the size of the page file frees more.